`claude-sonnet-5-5`, the ID of Claude Sonnet 5.5, uses adaptive thinking (Claude determines when and how much to think) if a Messages API request has no `thinking` parameter. This model answers `thinking: {"type": "disabled"}` with a 400 error. Its up-front thinking, the thinking that comes ahead of the response, is turned off with the `between_tools` type instead. That type takes no other field, and the request's effort must be `high` or below.

```json
{
  "model": "claude-sonnet-5-5",
  "max_tokens": 1024,
  "thinking": {"type": "between_tools"},
  "output_config": {"effort": "high"},
  "messages": [{"role": "user", "content": "Name three sorting algorithms."}]
}
```